**Silence after Claude commits**

Seeing nothing in a Claude Code session after Claude commits through its Bash tool is the expected result for a clean commit. Claude also receives no new prompt when the only issues found at commit time are ones already reported by the review that follows each turn. This handling of duplicates belongs to the commit and push review in the security-guidance plugin, which avoids re-prompting Claude about findings that the plugin's end-of-turn review has covered.